**Q: What's an MCP resource? Does Claude invoke it like a tool?**

No, a resource isn't called. In the Model Context Protocol (MCP), a resource is data identified by a URI, such as `config://app/settings`, and it is *read*. The host application browses the resources that a server makes available and decides which of them to load into context.

That places control with the application, whereas a tool is model-controlled and Claude decides when to call it. The `build-mcp-server` skill in the `mcp-server-dev` plugin (anthropics/claude-plugins-official) draws this read-versus-call distinction in its `resources-and-prompts.md` reference file.